**When too many members puts a whole role's access at risk**

Assigning too many people to an Anthropic-issued grant in Claude Enterprise can cost the entire role its access, and not only the extra members. The role editor shows a warning in this case, saying that everyone in the role will lose access until the limit is restored. The remedy is to look at the roles that hold the grant and cut down the membership of their groups. This limit exists on some grants only and is called the member cap.